**Q: Agent SDK session transcripts in SQL or a document DB: which example adapter, and how does it store things?**

Start from the Postgres example. It is the Claude Agent SDK's reference `SessionStore` adapter for relational databases and document stores alike. Every transcript entry becomes its own row or document, saved as JSON, and a key assigned at insert time determines the order of the entries.

For TypeScript, the code is in `examples/session-stores/postgres` in `anthropics/claude-agent-sdk-typescript`. For Python, it is `postgres_session_store.py` under `examples/session_stores/` in `anthropics/claude-agent-sdk-python`. The adapter isn't distributed as a package. Copy it into your project, install the client for your database, and adapt it, keeping the rule that `load` returns entries in the order `append` received them.